# Forum thread: limiting an agent to one part of a site

**Question.** I am moving from the Messages API web search and web fetch server tools to Claude Managed Agents. My researcher agent, which a coordinator calls in a multiagent session, should read only our blog. The entry `www.example.com/blog` in `allowed_domains` was rejected for `web_fetch`. What should I write?

**Accepted answer.** The field names match the Messages API, but the rules differ. In Managed Agents the settings live once on the agent instead of on each request, lists stop at 64 entries, `max_uses`, `citations` and `cache_control` do not exist, and `web_fetch` domains cannot include a path.

`web_search` does accept a suffix like `example.com/blog`, provided it has no spaces and none of `?`, `#`, `$`, `,`, `|`, `^`, `!`. The provider matches that as a URL pattern, so prefer a plain hostname there too.

Choose the hostname by what it covers. An entry includes its subdomains, and `www.` is just one more subdomain: `example.com` covers both the bare site and `www.example.com`. A narrower entry such as `blog.example.com` covers neither `example.com` nor `api.example.com`.

**Follow-up.** Does the researcher's list override the coordinator's?

**Reply.** No. The researcher is a roster agent, and its own lists, its callers' lists and the coordinator's current lists all apply together. Allow-lists intersect and block-lists add up, so it can narrow access but not widen it.

**Follow-up.** Can I adjust the researcher's list on a session that already exists?

**Reply.** Updating an idle session's tools changes the coordinator's lists, and every thread observes them from its next turn. The researcher's own lists remain as they were defined at session create.